Dmitri maintains the backend of a booking service and lets Claude Code run shell commands while he reviews other work. His worry is the destructive ones. Before anything deletes a directory or rewrites a branch, he wants a pause and a view of what would be affected.

The `blast-radius` mod in the anthropics/claude-code-playground repository addresses this. A mod is a Claude Code plugin with a hooks module that can change behavior and draw its own UI. When a risky shell command comes up, such as `rm -rf`, `git reset --hard`, a force push or a migration, `blast-radius` holds it, shows what it would change, and offers Proceed and Cancel buttons. Dmitri can try it for one session from the repository's `claude-code/mods` folder:

```bash
claude --plugin-dir ./blast-radius
```

It needs Claude Code 2.1.287 or later and is a personal setup shared as-is, not a recommendation.